Consent requirements do not always appear in the purchase agreement: healthcare, defense, financial services, telecom and government contracting overlays can add their own. For deals touching any of those, Claude is instructed to research the anti-assignment or novation rules that apply (federal contracts, government contracting novation and sector-specific consent statutes are the examples given) and cite the controlling rule. A stock, asset or merger structure can also shift how a prong, or condition, of the Material Contract definition is read. Both cautions are stated in material-contract-schedule, a skill in the corporate-legal plugin of Anthropic's claude-for-legal repository.